**Do the crisis tools in Claude cost anything?**

The services themselves cost nothing. Both kinds of support that Claude points to are free: the crisis helplines, where you talk to a trained person by phone, text, or chat, and the digital safety plan, a short personal guide you make with the nonprofit Koko. The one possible expense comes from your carrier. Standard phone or texting rates may apply when you call or text, and data usage charges may apply as well. The Koko safety plan also requires no account, and you can look up helplines at claude.findahelpline.com.